**What Anthropic learns when Claude edits a list in Word**

When Claude attempts a list edit in Word, Anthropic is told which of three kinds it was: starting a bulleted list, starting a numbered list, or adding an item to a list. The document's Track Changes setting is reported in Word as well. Anthropic also learns whether the open file is read-only and whether it is the sample file shown at installation. These values travel in the diagnostic metrics of the Claude for M365 add-in.